Candidate Claude models were compared last week for a car dealership's service-reminder writer, all using a prompt full of scaffolding added years ago for an older model. The newest model ranked poorly and cost more.

That ranking shouldn't be trusted. Current Claude models follow legacy scaffolding more literally than older ones did, so a swap judged under a dated prompt can put models in the wrong order and can even add cost. The fix is to run `prompt-audit`, the procedure for auditing an existing prompt, before taking any measurement meant to be kept. It is cheap, runs once, and removes noise from every comparison that follows. The developer discards last week's numbers, audits the prompt, checks the request parameters against the current API surface, and only then reruns the model comparison on the eval.